# Design note: managed settings for a Claude Code rollout

**Context.** A platform team is deploying Claude Code across an engineering organization. Managed settings are the settings that the organization deploys, as opposed to the user, project, and local files that developers edit. This note records which keys the team chose and why each belongs there.

**Sign-in.** Developers reach models through the company's LLM gateway. `inferenceIdpOidc` has them sign in to that gateway with their company accounts. Managed settings are its only valid home.

**Shared tools.** The team runs remote MCP servers that everyone should have. `managedMcpServers` provides them to every user alongside the servers each person adds. It is likewise managed only.

**Cost reporting.** The organization pays negotiated rates, so `modelPricing` is deployed to report spend at those contracted rates instead of list price. No developer file can set it.

**Several managed sources.** The team deploys settings from more than one managed source. `managedSourcesBehavior` composes all of them instead of using the highest-priority source alone.

**Embedded use.** Some developers run Claude Code through an SDK or IDE host, which can pass restrictions of its own. `parentSettingsBehavior` determines whether those restrictions are applied or dropped once managed settings are deployed. Both behavior keys are restricted to managed settings.

**Version floor and telemetry.** `minimumVersion` keeps auto-updates from installing anything below a chosen version. `otelHeadersHelper` runs the team's own command to generate rotating OpenTelemetry headers. Either key could go in any settings file, including `~/.claude/settings.json`, `.claude/settings.json`, and `.claude/settings.local.json`. The team placed both in managed settings to keep the rollout in one place.